`request_id` and `session_id` are two opaque identifiers in an Inference hooks frame, the request Anthropic sends to a Claude Enterprise organization's AI security server. `request_id` identifies a single frame for correlation and has the same value as the `webhook-id` header. `session_id` identifies the conversation when such an identifier exists, and your server shouldn't parse it. For Claude Code, `session_id` is best-effort and asserted by the client.